Product descriptions from an online shop's copy generator run to several paragraphs, while the page template displays only a few lines. The developer has spent a week trimming the prompt he sends to the Claude API and has never looked at what comes back.

A cost profile estimated from code covers output as well as input. It asks how long the visible responses are and what `max_tokens`, the request's limit on output, is set to. He samples some stored descriptions for length, then finds the `max_tokens` value in the request-building code and writes both into the profile.

These findings feed output-token hygiene, which is one of the free wins: levers that lower spend without lowering output quality. If the shop already logs `response.usage` for each request, a representative day of logs turns the input/output split into a measurement at zero API cost.